A required `anthropic-beta: mcp-tunnels-2026-06-22` header and the possibility of changes with no deprecation period are both marks of one Claude API feature in research preview: the Tunnels API. Code that calls it, for example to archive a tunnel's CA certificate, has to send that beta value on its requests. Whoever maintains such code cannot count on a deprecation period before Anthropic alters the Tunnels API.